`/termination-review` is a skill in the employment-legal plugin, also called the Employment Counsel plugin, which Anthropic publishes in its GitHub repository anthropics/claude-for-legal. The skill covers three areas of a planned dismissal: detecting high-risk flags, handling severance and the release, and working out final pay timing by jurisdiction. Its argument is a description of the termination or attached documentation. It is meant for use when a user says "reviewing a termination", "can we fire this person" or "term review", or otherwise describes a termination scenario.

```
argument-hint: "[describe the termination, or attach documentation]"
```